An engineering lead wants to watch several teammates' screens side by side during a debugging session, rather than one person's at a time. The team's meeting tool uses the Zoom Video SDK for Web.

Rendering multiple share views is possible in SDK version 2.2.10 and later. `stream.getMaxRenderableShareViews()` reports the largest number of share views that can be rendered. `stream.getShareUserList()` lists the users who are sharing. For each of them, `attachShareView` returns an element that can be appended to a container on the page:

```javascript
const maxViews = stream.getMaxRenderableShareViews();
console.log('Can render up to', maxViews, 'share views');

const sharers = stream.getShareUserList();

for (const sharer of sharers) {
  const element = await stream.attachShareView(sharer.userId);
  document.getElementById('multi-share-container').appendChild(element);
}
```

Each sharer gets a separate element, so all of the screens end up inside the same `multi-share-container`.